Planning documents for a crossword syndicate ask a simple question: how far can one session fan out when its agent checks thousands of clues? The syndicate runs self-hosted Claude Managed Agents with default settings, and the fan-out uses dynamic workflows, which are runs that start many agents. Four defaults set the bounds:

| Setting | Default | What it counts |
| --- | --- | --- |
| `workflows.max_agents_per_run` | `1000` | Agents that one run starts in total |
| `workflows.max_live_threads_per_run` | `64` | Agents that one run has at once |
| `workflows.max_live_threads` | `128` | Agents at once across all of a session's runs |
| `workflows.max_open_runs` | `10` | Runs that one session has open |

The per-run and per-session numbers combine. Four open runs at 64 agents each would total 256, but the session as a whole can have only 128 workflow agents at once.